**Q: After creating a cron job, do I need to work out the next run time myself and allow for jitter on top?**

No. The `CronCreate` tool output in the Claude TypeScript Agent SDK has an optional `nextFireAt` number that gives the next run time in epoch milliseconds. Jitter, the offset applied to a job's scheduled time, is already included, so `nextFireAt` is when the job is set to run and needs no adjustment.

```typescript
function nextRun(output: { nextFireAt?: number }) {
  return output.nextFireAt === undefined ? null : new Date(output.nextFireAt);
}
```

The field has two version requirements: TypeScript Agent SDK v0.3.299 or later and Claude Code v2.1.299 or later. If you are on an older release, upgrade before depending on it, and keep the undefined check since the field is optional.